A game studio runs a build-assistant agent on its own machines. One morning a session appears stuck. It is waiting for something, no error was reported, and the studio's worker logs show that a memory store failed to mount.

This matches a specific case in Claude Managed Agents on a self-hosted environment. When the worker fails the work item it claimed, the session sits `idle` with `stop_reason: requires_action` and no error event. Sending `user.interrupt` re-queues the work for the next worker claim. With the TypeScript SDK's beta method:

```ts
await client.beta.sessions.events.send(sessionId, {
  events: [{ type: 'user.interrupt' }],
});
```

The behavior is an exception to the usual rule. A `user.interrupt` exists to halt a running agent, and against a session that is already `idle` it is normally a no-op. The re-queuing effect applies to a self-hosted session whose worker failed its claimed item.